**Can Claude Code write the first draft of my CLAUDE.md? And if a coworker already made one, will I wipe it out by trying?**

It can, and the existing file is safe. Run this command in Claude Code:

```
/init
```

Claude analyzes your codebase and generates a starting CLAUDE.md, the instruction file it reads at the start of every session. The draft contains the build commands, test instructions and project conventions that Claude discovers. When a CLAUDE.md is already present, `/init` suggests improvements to it and does not overwrite it, so your coworker's work stays in place. Treat the result as a starting point, and refine it by adding instructions that Claude wouldn't discover on its own.